The PowerPoint XML Reference is the file `plugins/agent-plugins/pitch-agent/skills/pitch-deck/reference/xml-reference.md` in the GitHub repository anthropics/financial-services. It belongs to the pitch-deck skill of the Pitch Agent, one of the repository's workflow agents for financial services. The file collects XML patterns for editing PowerPoint programmatically when working directly with the OOXML format. Its stated scope is narrow: the patterns are for "reference and targeted modifications", not for wholesale construction of slide elements.